**Q: I like to reorganize my folders on my Mac. If I rename or move a folder that's connected to a Cowork cloud session, do I have to go through connecting it all over again?**

Not since Claude Desktop v6.6395.0, released on 2026-11-17. That version added a Cowork prompt on macOS for this case. When a folder connected to a cloud session is renamed or moved, the prompt lets you keep it connected, so you don't have to connect it again. The release added this prompt for macOS only.